Kofi keeps a hand-typed spreadsheet of the settings his company's service can push to Claude Desktop, and it drifts out of date after every update. He can drop it. The keys that a bootstrap server (the HTTPS endpoint returning each user's configuration) may set are published as machine-readable JSON Schemas. They are generated from the same source as the configuration reference and updated with each release. There are two:

* `/third-party/claude-desktop/schemas/bootstrap-config-v2.schema.json` is the recommended one, a nested format with a discriminated `inference` object.
* `/third-party/claude-desktop/schemas/bootstrap-config-v1.schema.json` is a flat format, with managed-configuration key names such as `inferenceProvider` at the top level.

Claude Desktop accepts either format, so Kofi's existing flat responses keep working, and v2 is the recommended choice for anything new he writes.